**Q: After a few rounds with Claude the output looks great. At that point it's basically Claude's work and I just ship it, correct?**

Not in the AI Fluency Framework. The Description-Discernment loop, taught in the Claude Academy course "AI Fluency: Framework Foundations", has a fourth step after Describe, Discern and Refine. It is called Integrate, and it brings in your own expertise and judgment.

In this step you add your unique perspective, creativity or domain knowledge. You make the final decisions about what to keep, modify or discard. You also take responsibility for the final output. With a training guide, for example, you might add examples from your own experience, cut a section that doesn't fit your team, and then stand behind the finished guide as its responsible author.